My Marketplace Apps is a user role in Exchange Online that controls whether people can install add-ins from the store for themselves. Microsoft enables it for everyone by default, but an organization can remove it. Someone whose own install of Claude for Outlook does not complete should ask the Microsoft 365 administrator either to assign the My Marketplace Apps role or to deploy Claude for Outlook to the organization.